**The prompt-injection misread on Claude Sonnet 5.5**

The prompt-injection misread is a side effect of Claude Sonnet 5.5's training against indirect prompt injection, in which malicious instructions come in through tool results or other content read during a task. A real message typed by the user mid-task is sometimes taken for such an attack. This can occur if the message sits inside a `tool_result` block, or reaches the model as a mid-conversation system message directly following a tool result. The model may then report that the tool result held text posing as the user, and either disregard the message or request confirmation.